# Action URLs in the Claude API's beta user profiles API

In the Claude API's beta user profiles API, a user profile represents an end customer, also called the end user. The Create Action URL endpoint produces a link for that person, and the link sends them to the Verification Portal.

The endpoint lives under the profile it concerns:

```
POST /v1/user_profiles/{user_profile_id}/action_urls
```

Two parties are involved. The caller sends the POST request and receives a link. The person who opens that link is the one who takes the action. The request therefore has to say which action that is, and it does so through the body's one parameter, `action`, whose type is `BetaUserProfileAction`.

The documented kind of action is enrollment. It is expressed as a `BetaUserProfileEnrollEndUserAction` object, which carries a `type` field with the value `"enroll_end_user"`. With this action, the end user represented by the profile enrolls in a program. The complete request body looks like this:

```json
{
  "action": {
    "type": "enroll_end_user"
  }
}
```

What comes back is a `BetaUserProfileActionURL` object. It is a URL meant to be given to the person who takes the requested action, which for `enroll_end_user` is the profile's end user.

The sequence is short: choose the profile, name the action in the body, POST to the profile's `action_urls` path, and pass the returned URL on to the end customer so that they reach the Verification Portal.